**Q: I want to read how lead-triage weights its scores and see a sample result. Which supporting files come with the skill?**

The lead-triage skill in Anthropic's Small Business plugin (GitHub repository anthropics/knowledge-work-plugins) points to three reference files.

- `reference/hubspot-scoring.md` holds the HubSpot field names, the scoring weights and the ICP defaults, meaning the profile that company fit is scored against.
- `reference/gotchas.md` covers edge cases: stale data, zero leads, pipeline disambiguation and customer contamination.
- `reference/examples/happy-path-triage.md` is a worked output for a 7-lead list, with a draft and a slot proposal.

For the weights, open the first file. The third shows what a finished triage looks like.